**Our Go service creates a Claude Managed Agents session and then makes a second request to define the outcome. Can those be collapsed into one call?**

Yes. The session create request in Claude Managed Agents (beta, header `managed-agents-2026-04-01`) can carry the outcome itself. Pass a single `user.define_outcome` event, the one holding the description of the end result and the grading rubric, among the request's initial events. That one call creates the session and starts work toward the outcome.

The field is named `initial_events`, with different spellings in some SDKs:

- Go and C#: `InitialEvents`
- Java and PHP: `initialEvents`

Your Go code would therefore set `InitialEvents` on the create request and drop the separate event send.